The Chronograph MCP server is a Model Context Protocol (MCP) server that lets Chronograph's clients connect the private capital portfolio data managed on the company's platforms directly to Claude. It is available as a Claude direct connector in the Claude Partners Directory. Anthropic's case study says that, through Claude, private equity professionals can instantly analyze fund performance, underlying company metrics and exposure analytics across their complete private investment portfolio.